**Setting the Google Cloud project for Claude Desktop on 3P, and when users must approve it**

How the Google Cloud project ID reaches Claude Desktop on 3P determines whether the user has to consent to it. No approval is required when it comes from the Enterprise Admin Console, an MDM profile or the local configuration file. When a bootstrap server supplies it, the user must approve before it takes effect, except where that server's address was set by machine-scoped device management, and `trustBootstrapDelivery` overrides this default. The project ID for Vertex AI inference (Google Cloud's Agent Platform) lives in the string key `inferenceVertexProjectId`, present since version 1.2581.0.